OpenTelemetry export from the Claude API is eligible for zero data retention (ZDR), with restrictions that apply to Covered Models. A span has the same ZDR eligibility as the feature that produces it. HIPAA organizations can export metadata. SDK spans travel directly from your environment to your exporter. After delivery, the service you chose holds the data outside Anthropic, under its own retention and access controls.